A ZIP archive of .docx files, one per tab that holds text, is the form in which the Compliance API hands over a document's current text for Claude Enterprise. The archive omits edit history, comments and uploaded files, and the download is in beta. It comes from `GET /v1/compliance/apps/code/artifacts/{artifact_id}/content?multi_file_format=zip`. The documents concerned are Claude Docs, which List code artifacts reports with no entries in `versions`, `published_version_id` equal to `null`, and the `artifact_type` value `claude_docs`.